**Telling which user produced a record**

Records that Claude Desktop on third-party (3P) sends to your OpenTelemetry collector identify their user in two ways, on the streams from the Claude tab, Code sessions and the app itself. One value is the login name on the operating system, and the other matches the identity displayed in the app's account menu. Neither is included in the telemetry that goes to Anthropic. To attribute a record, read the resource attribute `process.owner` for the login name and `enduser.id` for the signed-in identity.